A facilities developer named Wen has Python logic that finds free meeting rooms, and staff currently email her to run it for them. She wants Claude to call it directly when someone asks for a room.

The MCP Python SDK fits this job. An MCP server offers tools that Claude can call, and with this SDK each tool is a Python function with `@mcp.tool()` above it. The top of her tool looks like this:

```python
@mcp.tool()
async def find_available_rooms(
    day: date, hour: int, people: int = 1
) -> dict[str, Any]:
    """Find rooms that are available for one hour and seat enough people."""
    ...
```

The text in triple quotes is the docstring, and annotations such as `int` in `hour: int` are type hints. Claude never sees the function's code, so Wen should extend this one-line docstring with when to use the tool and what it can't do.